Three questions carry the most weight when deciding which brand documents to trust: how recently was it updated (30%), does it explicitly define the brand voice (25%), and how much organizational authority stands behind its author (20%)? These are the recency, explicitness and authority factors, the top three of five ranking factors applied in priority order. They belong to the source ranking algorithm that Tribe AI's Brand Voice plugin uses in its discover-brand skill.